The integration guide from a vineyard's sensor vendor says that the client secret goes in the body of the token request. A developer connecting a harvest-planning agent to the vendor's OAuth 2.0 MCP server needs to turn that sentence into a setting.

In Claude Managed Agents vaults (beta, header `managed-agents-2026-04-01`), an `mcp_oauth` credential with a `refresh` block has Anthropic renew expired access tokens. The field `refresh.token_endpoint_auth.type` says how that refresh call authenticates. It takes one of three values:

- `client_secret_post` puts the client secret in the POST body.
- `client_secret_basic` uses HTTP Basic authentication with the client secret.
- `none` is for a public client.

The vendor's wording matches the first value, so the `refresh` block contains:

```json
"token_endpoint_auth": {
  "type": "client_secret_post",
  "client_secret": "abc123..."
}
```

The `client_secret` is write-only and isn't returned in API responses.